Every product launch at a smart home hardware company changes what its support community needs to police. The developer who owns the forum's trained classifier dreads each policy memo, because a new rule means relabeling old posts before anything can ship.

That burden comes with the method: once a traditional machine learning approach is established, changing it is laborious and data-intensive. Policies that are likely to evolve are an indicator for using Claude for content moderation instead. As product or customer needs shift, Claude adapts to changed or added policies without extensive relabeling of training data.

With the Claude API, the moderation needs are defined in a prompt, and the unsafe categories are a customizable list. In Python, that list is plain strings:

```python
unsafe_categories = ["Hate", "Privacy", "Specialized Advice"]
```

When a memo adds a rule, the developer can add a matching category to this list.